**Q: I'm new to fund operations. My understanding is that Claude extracts the terms from notices and confirms and then flags anything that doesn't match for us to deal with. Have I got that right?**

You have. Anthropic's guide "The AI Investment Firm" describes Claude turning notices, confirms and portfolio-company reporting packs into structured terms. Claude checks those terms against the firm's records and flags mismatches for the operations team. Confirms are confirmations, and reporting packs are the reports that come from portfolio companies. The same use case also has Claude comparing broker and administrator statements against internal numbers, with each discrepancy cited by page.